# Design Note: Choosing Among Instructions, Reference Files and Scripts in a Claude Skill

A Claude skill teaches Claude a process by bundling three types of content: instructions, reference materials and scripts. In a skill folder such as `my-skill-name`, the instructions are in `SKILL.md`, which sits alongside the `scripts`, `references` and `assets` folders. Knowing the three types helps you say what you need when you create a skill through conversation with Claude.

**Reference materials and assets** fill the gap when Claude needs actual files to consult or to use in its output. You upload them while the skill is being created.

| Category | Examples |
|---|---|
| Brand assets | font files, logos, color palettes, design templates |
| Reference documents | policy guides, workflow procedures, database schemas |
| Templates | spreadsheets with formulas, presentation layouts, document styles |
| Data files | CSV lookup tables, JSON configurations, pricing databases |
| Media files | audio samples, images, video clips |

Placement is Claude's decision: it either embeds the guidance in the `SKILL.md` instructions or bundles it as a reference file.

**Scripts** are executable code files. Claude runs them for complex operations, which they handle more reliably than instructions alone. Four kinds of work are typical:

- Data work, including cleaning data, running calculations and creating charts or dashboards.
- Document work, including batch editing and applying formatting.
- Integrations that connect the skill to other tools, for instance by fetching data from external sources.
- Media processing that transforms images, edits videos or generates audio.

Writing this code is not your job on the conversational path. When your description includes a task that needs a script, Claude recognizes it and creates the code automatically.